**What in our network could break calls to the model provider once we upgrade self-hosted Claude Managed Agents from 0.16.0? I'd like to know where to look first.**

For upgrades from 0.16.0 or earlier, four situations on the path to your inference provider can make model calls fail:

- **A proxy adds `cache_control` to model calls.** Turn that behavior off.
- **A proxy filters requests to the Claude API.** Allow the `anthropic-beta` header and the `thinking.block_binding` field, or turn off earlier thinking if you can't.
- **An `anthropic-messages` model gateway rejects streaming.** Set `inference.gateway.streaming` to `false`.
- **An `anthropic-messages` model gateway rejects web tools.** Delete every `web_tools` setting. Agents that name a web tool and leave it on are then refused, and other agents lose the tools with no error.